**Uploading plugins without losing any by surprise**

A developer who packages plugins for her agency in Claude for Government keeps a handwritten list of them before every upload, in case some disappear. She is also puzzled when one organization's plugin behaves differently from the tenant's version.

Release 2026.12.07.1 changed both places that she uses. The **Add plugins** dialog began asking before an upload removes plugins, so she can stop at the prompt if the removal isn't intended. The dialog also began saying why it can't upload a dropped folder, or a file that changed after she chose it.

For the second puzzle, she looks at the **Plugins** card. Since that release, it shows when an organization has its own copy of a tenant's plugin, or its own settings for that plugin. Either one is worth checking when behavior differs.